Back from six months of leave, a procurement officer named Hye-jin wants Claude to catch her up on vendor emails and Teams discussions. She selects **Work or school account**, types her company login correctly, and still can't get through sign-in.

She is connecting Claude's Microsoft 365 connector, which lets Claude search Outlook, SharePoint, OneDrive, and Teams with the access her account already has. For a work or school account, a failed sign-in calls for two checks beyond choosing the right account. One is whether her Microsoft 365 license is active. The other is a review of her organization's third-party app policies. Hye-jin messages her IT team and asks them to confirm that her license is active after the leave and to go over those policies with her before she tries again.